Elena is drafting a philosophy thesis proposal and treats AI like a vending machine: one question in, one answer out, window closed. If the answer disappoints her, she gives up on it. She would like something closer to a back-and-forth with a sharp colleague.

Two competencies of the AI Fluency Framework, taught in Claude Academy's AI Fluency for Students course, are meant to work that way. Description covers communicating with the AI about product, process and performance. Discernment is critical evaluation at those three levels. Together they form a continuous feedback and improvement loop, and that loop transforms AI from a tool into a thinking partner. In practice, Elena describes what she needs, evaluates what comes back, lets that evaluation shape her next description, and keeps cycling instead of stopping after one exchange.